One channel is enough to show what Claude Tag read-only mode does. A pipeline (scripts or Terraform calling the Claude Tag API, a beta for Claude Enterprise organizations only) has turned Claude off there, and a person then tries to turn Claude on in claude.ai. If the mode is on, claude.ai rejects the attempt. If the mode is off, the person succeeds, and Claude stays on until the pipeline sets the value again.